**Bash tool support across Opus, Sonnet and Haiku**

The bash tool (`bash_20250124`), the Claude API client tool for requesting shell commands, is supported on these Opus, Sonnet and Haiku models:

- **Opus:** `claude-opus-5-6`, `claude-opus-5-5`, `claude-opus-5`, `claude-opus-4-8`, `claude-opus-4-7`, `claude-opus-4-6`, `claude-opus-4-5-20251101`
- **Sonnet:** `claude-sonnet-5-6`, `claude-sonnet-5-5`, `claude-sonnet-5`, `claude-sonnet-4-6`
- **Haiku:** `claude-haiku-5-5`, `claude-haiku-4-5-20251001`

With each of them, Claude names the command and the developer's application runs it.